A `404 Not Found` from a Model Context Protocol (MCP) server can mean two things. A legacy HTTP+SSE server may lack the modern MCP endpoint altogether, or a Streamable HTTP server on revision 2026-07-28 may not implement the RPC method that was called. The client tells them apart by looking at the response body. In the second case the server is required to include a JSON-RPC error with code `-32601`, which stands for `Method not found`.